Eight tools support quoting MGT small-business commercial insurance from Claude. Three have names that begin with `get_`, namely `get_product_create_schema`, `get_quote_schema_catalog` and `get_quoting_plan`. Another three end in `_quote`, which are `create_quote`, `edit_quote` and `validate_quote`. The remaining two are `appetite_check` and `resolve_business_classification`. All eight belong to MGT Quoting, a plugin in the Claude marketplace for licensed insurance agents.